Losing every route at once, and not just the newest one, is the result of adding too many to a Claude Enterprise MCP tunnel. The stack's tunnel client is unable to connect when the number exceeds 100, which leaves all of its routes out of service. To check where you stand, count every route on the tunnel and include any that serve an OAuth authorization server. That total is what the 100-route maximum measures.